**srt session start with a readable protected path (Windows)**

A session of Anthropic Sandbox Runtime (srt) on Windows (alpha) still starts when a protected path, one meant to be excluded from the profile read grant, is readable through an access-list entry srt wrote and can no longer remove. The srt README gives the reason: refusing every session over an object the user cannot change "would cost the sandbox and close nothing". A per-command deny is no remedy, because it would have to be written to the same access list.